A medical writer compares two versions of a trial forecast report and notices that one part grew after the final polish. She expected editing to shorten the text and asks whether the growth is allowed.

It can be, under the style guide of Anthropic's Clinical Trial Forecast skill. The guide says: "The copy-edit pass may lengthen a part by up to 10% when that is what splitting sentences costs." The allowance has both a ceiling and a condition. Growth is capped at 10% of the part, and it is permitted when splitting sentences is the cause. The same guide allows no sentence over 30 words and asks for one idea per sentence. She can check that the part grew by no more than 10% and that the added words came from split sentences.